**Is removing a server tool free for the cache?**

Dropping a tool can look harmless, but the Claude API prompt cache does not always treat it that way. Take an agent that gathers sources from the web in early turns and then has that ability switched off before writing its summary. The request without the tool finds the system and messages caches invalidated. For web search, disabling carries the same invalidation as enabling.